Sanjay builds an internal tool in TypeScript that should call Claude on Google Cloud under impersonated credentials, not whatever identity the machine happens to have by default.

The `AnthropicGoogleCloud` client in `@anthropic-ai/google-cloud-sdk`, the SDK for Claude Models on Google Cloud (Anthropic managed), lets him override the default credential chain. He passes a `GoogleAuth` or an `AuthClient` from `google-auth-library`, through the `googleAuth` or `authClient` option, and the client takes its Google bearer token from that object instead of Application Default Credentials. A `GoogleAuth` is passed like this:

```ts
import { AnthropicGoogleCloud } from '@anthropic-ai/google-cloud-sdk';
import { GoogleAuth } from 'google-auth-library';

const client = new AnthropicGoogleCloud({
  project: 'my-gcp-project',
  workspaceId: 'wrkspc_...',
  googleAuth: new GoogleAuth({ scopes: 'https://www.googleapis.com/auth/cloud-platform' }),
});
```

A `bearerTokenProvider`, if one is also given, would take precedence over this object.